During a playtest simulation, a board game publisher's agent throws away a Claude response that came back empty. Moments later the card balance job, `toolu_01`, finishes, and the developer wonders where its result belongs.

A response left out of `messages`, whether it was empty or `max_tokens` cut it off in the middle of a tool call, leaves the previously sent `user` message at the end of the history. On the Claude API a new async result goes into that same message. If the message has no block for the call, the result, running or final, is added. Other blocks remain untouched, including the answer to a wait call, which records how that wait ended:

```json
{
  "role": "user",
  "content": [
    {
      "type": "tool_result",
      "tool_use_id": "toolu_02",
      "content": "A result arrived."
    },
    {
      "type": "tool_result",
      "tool_use_id": "toolu_01",
      "content": "Job 9: 500 games simulated."
    }
  ]
}
```